Setting the metadata key `foo` to "string" on a work item in a self-hosted environment takes one curl command against the Claude API, authenticated with the key in `$ANTHROPIC_API_KEY`:

```bash
curl https://api.anthropic.com/v1/environments/$ENVIRONMENT_ID/work/$WORK_ID -H 'Content-Type: application/json' -H 'anthropic-version: 2026-10-21' -H 'anthropic-beta: managed-agents-2026-04-01' -H "Authorization: Bearer $ANTHROPIC_API_KEY" -d '{"metadata": {"foo": "string"}}'
```

`$ENVIRONMENT_ID` and `$WORK_ID` select the work item, and the JSON body is merged into its existing metadata. The command calls the beta endpoint named Update Work Item.